Developer API keys call Claude in one workspace or several within a Claude Console organization, the kind of organization used for building with the Claude API. A program can manage these keys through the Admin API, which also covers the organization's members and workspaces. They are distinct from Console Admin API keys, which manage the whole organization and which only admins create. The managing program obtains its own administrative credential, an Admin API key or token, before it starts.